`/ip-clause-review`, a skill in Anthropic's claude-for-legal repository, treats work-for-hire as a doctrine that varies by jurisdiction and should be flagged when an agreement implicates it. According to the skill, the US doctrine is statutory (17 U.S.C. § 101) and, for independent contractors, applies only to enumerated categories. The UK implies assignment in the employment context but not always for contractors. Civil-law jurisdictions, the skill says, handle the matter differently again.